**Getting a Claude Code alert for only some notification types**

Suppose a desktop alert should appear for permission prompts and stay silent otherwise. The value `permission_prompt` is a notification type, which is the field that the `Notification` hook event compares with its matcher in Claude Code. This macOS example uses it:

```json
{
  "hooks": {
    "Notification": [
      {
        "matcher": "permission_prompt",
        "hooks": [{ "type": "command", "command": "osascript -e 'display notification \"Claude Code needs your attention\" with title \"Claude Code\"'" }]
      }
    ]
  }
}
```

The remaining types are `idle_prompt`, `auth_success`, `auth_storage_failure`, `elicitation_dialog`, `elicitation_url_dialog`, `elicitation_complete`, `elicitation_response`, `agent_needs_input`, `agent_completed`, `quota_auto_resume_fired`, `quota_auto_resume_stale`, `quota_auto_resume_disabled` and `plugin_notification`.